**Q: Default vital-sign bounds in clinical-note-extract?**

A: When a schema omits `range`, the clinical-note-extract skill in Anthropic's anthropics/healthcare repository uses these plausibility ranges for vital signs:

- heart rate: 20–300 bpm
- systolic BP: 40–300 mmHg
- diastolic BP: 20–200 mmHg
- temperature: 30–45 °C, or 86–113 °F
- SpO2: 40–100%

These are sanity bounds and should not be read as normal ranges. The skill treats a value outside them as almost certainly a unit or transcription error, which should be flagged rather than dropped. Temperature has two separate ranges, one for Celsius and one for Fahrenheit, and the extracted value keeps whichever unit the note used.